**Shift handoff: EFS bucket on Amazon S3 rejecting writes**

*Context for the incoming engineer:* our workspace runs on Claude Platform with Enterprise Frontier Safeguards (EFS, in beta). One Amazon S3 bucket in our account receives everything EFS sends us, and Anthropic currently can't write to it.

*Why traffic still looks healthy.* The bucket holds Sealed Safety Data, meaning prompts, responses, and model reasoning encrypted in Anthropic's format. When that data can't be written, requests to the workspace continue through a grace period of up to 24 hours. Once it's over, Anthropic might refuse them, so successful calls tonight don't show that the problem is fixed.

*What we can lose.* Anthropic retries the failed writes, but only for a limited time, and it won't send the data to Anthropic-managed storage as a fallback. On Claude Platform, Sealed Safety Data that hasn't reached S3 is deleted about 72 hours after the request that produced it. Don't pass that figure to teams using S3 on any other platform, where deletion can come as early as about a day after the request.

*Why reviewers see nothing new.* The same bucket receives Transcripts (readable copies of prompts and responses) and Safety Cases. Neither arrives there while writes fail. Safety Correspondence, which covers Safety Cases, Safety Notices, and our Safety Case Responses, is handled like Transcripts in a write failure. On Claude Platform and Claude Platform on AWS, a failure of that storage alone wouldn't block requests. The risk to traffic comes from the Sealed Safety Data side.

*First action.* Confirm that our Anthropic account team has been told. They should hear about a failure as soon as we notice it, because Anthropic deletes data that never reaches the bucket.